**In what order does the build-connector skill try ways of hooking up a tool?**

The build-connector skill in Anthropic's Small Business plugin (in the GitHub repository anthropics/knowledge-work-plugins) ranks four build paths. First comes an existing Claude connector or MCP server. Second is a Zapier connection. Third is a scheduled export, where the system emails or drops a file on a timetable. Last is a screen-level workaround, which depends on the vendor's interface. The skill tells Claude to prefer the boring option, and its stated reason is that "the owner cannot debug a clever integration that fails in November." The owner here is a small business owner, the person left with the integration after it is built.